**`OTEL_RESOURCE_ATTRIBUTES` and `OTEL_SERVICE_NAME` in Claude Desktop local sessions**

`OTEL_RESOURCE_ATTRIBUTES` (custom attributes) and `OTEL_SERVICE_NAME` (a service name) label the OpenTelemetry data from local Code tab sessions in Claude Desktop. An administrator sets one or both in the `env` block of a Claude Code MDM policy or managed settings file:

```json
{
  "env": {
    "OTEL_RESOURCE_ATTRIBUTES": "department=engineering",
    "OTEL_SERVICE_NAME": "engineering-claude-code"
  }
}
```

Two conditions must both hold for local sessions to use them: the policy or file doesn't set the `policyHelper` key, and developers run Claude Desktop v4.20458.0 or later with a Claude account.